Shorter support resolution times can come from understanding what a customer wants at first contact, according to Anthropic's financial services guide to building autonomous AI agents. In its design, past interactions, account status and real-time sentiment are analyzed so that context is ready ahead of the conversation. Amazon Connect sends the customer straight to a specialized Claude agent for an area such as disputes, loan applications or account inquiries. The guide labels this intelligent routing and resolution.